Competitive-brief, a skill in Anthropic's product-management plugin, draws a line between two kinds of reasons when analyzing won and lost deals. Product reasons cover features and quality. Non-product reasons cover pricing, brand, relationship and timing. The skill also asks for a competitive win rate for each competitor, which it defines as the percentage of deals involving that competitor that you win.